`tools/call` is the Model Context Protocol (MCP) request that invokes a tool with a set of arguments. SEP-1303, an MCP proposal created on 2025-08-05, observes that language models can read a tool's input validation error message, learn from it, and send the `tools/call` again with corrected parameters. It attaches one condition: this works only if the error feedback actually arrives in the model's context window. Without that, the model has nothing to correct from.